The manager of a small prospecting team keeps hearing the same complaint. Whenever a rep needs a one-off answer about accounts, the request waits in line for the data team, while customer messages pile up. She asks how another team has dealt with this.

John Albert, a business development rep at Anthropic, described his team's approach in the article "How Anthropic's business development team uses Claude to run inbound and outbound at scale." According to Albert, the team uses Claude for three kinds of work: researching account books, drafting replies to customers, and addressing the ad-hoc requests that used to queue behind data teams. The third use matches the manager's bottleneck, and the second matches her backlog of customer messages.